A contractor writing a capture tool for a podcast studio needs his Windows app to begin pulling raw meeting media, and to ask for permission when it has none. The Windows Meeting SDK reference in the Zoom plugin (a partner-built plugin in Anthropic's knowledge-work-plugins repository) shows a check-then-start pattern, condensed here without its log lines:

```cpp
bool CheckAndStartRawRecording() {
    IMeetingRecordingController* recordCtrl =
        meetingService->GetMeetingRecordingController();
    if (!recordCtrl) {
        return false;
    }
    SDKError canStart = recordCtrl->CanStartRecording(false, 0);
    if (canStart == SDKERR_SUCCESS) {
        SDKError err = recordCtrl->StartRawRecording();
        return err == SDKERR_SUCCESS;
    } else {
        recordCtrl->RequestLocalRecordingPrivilege();
        return false;
    }
}
```

The controller pointer is tested for null first. `StartRawRecording()` runs only when `CanStartRecording(false, 0)` returns `SDKERR_SUCCESS`. Any other result leads the example to report that host, co-host or recording permission is needed, call `RequestLocalRecordingPrivilege()`, and return false without starting the recording.